**How does `/apollo:prospect` get contact details for the people it finds, and what if there are more than a handful?**

The Apollo plugin's prospect skill enriches leads through `mcp__claude_ai_Apollo_MCP__apollo_people_bulk_match`. For each person it passes `first_name`, `last_name` and `domain`, and it sets `reveal_personal_emails` to `true`. One call covers up to 10 leads. A longer list is split into batches across multiple calls, so 25 leads would take three. This step consumes credits, and the skill tells Claude to give you the exact number before it goes ahead.